**Q: We run automation under a service account, and I'd love to see just the Claude API keys that operate as that account. Also, can I find keys that aren't tied to anyone at all?**

Both are handled by `principal_ids[]` on the List API Keys endpoint (`GET /v1/organizations/api_keys`, beta organization reference). A principal is the user or service account that an API key acts as. The parameter is an optional array of strings, and it filters keys by the principal's ID.

```bash
curl -G https://api.anthropic.com/v1/organizations/api_keys \
    --data-urlencode "principal_ids[]=$PRINCIPAL_ID" \
    -H "Authorization: Bearer $ANTHROPIC_API_KEY"
```

Set `$PRINCIPAL_ID` to your service account's ID, or to a user's ID. For your second question, pass an empty value: it matches the API keys that act as neither a user nor a service account.